Claude Haiku 5.5 is the current Haiku, a fast, low-cost model with a 1M context window and 128K maximum output. Its Claude API model ID is `claude-haiku-5-5`. That ID covers the names "haiku" and "haiku 5.5", the descriptions "fast" and "cheap", and any attribute phrasing of Haiku such as "latest haiku" or "newest haiku".